**`org_external_storage_draining` in the Compliance API**

The `org_external_storage_draining` activity in the Claude Compliance API feed (`GET /v1/compliance/activities`) records that External Storage, a bucket the organization owns and registered, began draining. Draining starts when the workspace update or archive that detached the storage left no workspace using it. Once that detach takes effect, no new data goes to the storage's bucket. The data already in the bucket is kept until it expires.